**I have 40 Git marketplaces to check before we connect them. Validation counts as a read, so can I fire them all off inside a minute?**

No. In the Plugins API for Claude Enterprise, marketplace validation does count toward the read limit, but it also has its own cap of 10 requests per minute across both validation endpoints. Both limits are checked before the request body is read. Spread your 40 checks over at least four minutes.

The other per-organization limits are:

- **Reads, 300 requests per minute:** every `GET` endpoint, plus marketplace validation.
- **Writes, 60 requests per minute:** creating a plugin or version, changing the served version (the one members get), deleting, setting or removing an installation setting, and updating a marketplace.